A recruiter for a building firm has three recordings to deal with this week. One interview sits in a shared Dropbox folder, another is a file on her laptop, and a third has not happened yet because it is a Teams call on Thursday. The Scriptivox plugin for Claude accepts recordings in three ways, and each of her cases matches one. For the first, she asks Claude to transcribe the link, since Google Drive and Dropbox links are both accepted. For the second, she drops the file into the upload box in the chat. For the call, she sends a bot to record it; Scriptivox's bot can record Zoom, Google Meet, Teams or Webex calls.